Zoom Whiteboard for Claude works with the content of Zoom whiteboards through three tools, all of whose names begin with `whiteboard_content`. The Claude marketplace plugin has one tool to get content, one to save content and one to delete content. These three are part of the plugin's 16 tools and are separate from the ones that create or delete whole whiteboards.

```
whiteboard_content_get
whiteboard_content_save
whiteboard_content_delete
```